MCP Apps is a Model Context Protocol (MCP) extension that Claude supports, and it lets MCP servers render interactive UI directly in the conversation. A user can see what a connector is doing and work with it inline, with no need to switch tabs. Anthropic listed MCP Apps on July 28, 2026 among the MCP capabilities it had shipped in Claude that year.